**Before my first agent goes live, which kill switches and spending controls should I know about?**

I'm new to Claude Managed Agents and would rather plan for trouble now.

**Answer:** Make two decisions up front: give every session a budget at the moment you create it, and settle ahead of time how you will stop an agent. Claude Managed Agents (beta) offers these controls:

- A session budget, which caps spend for one session.
- A deployment budget, which puts that cap on each session a deployment starts.
- The `user.interrupt` event, which halts the model response.
- Archiving or deleting a session.
- Pausing or archiving a deployment.
- Archiving or deleting a vault or a credential, which takes a secret away from running sessions.

The budget has to come at creation, since a session that starts without one can never be given one.